During a hackathon, Amara has ten minutes to give her Managed Agents prototype on Amazon Bedrock somewhere to keep what it remembers. She wants the smallest request that will work.

The Create a Memory Store endpoint in the Claude API beta on Amazon Bedrock, `POST /anthropic/v1/memory_stores`, needs only one body parameter, `name`. A memory store is a named container for agent memories, and Amara's body can be this short:

```json
{"name": "Hackathon Notes"}
```

The other three body parameters, `backend`, `description` and `metadata`, are optional, so she can leave them out. Two headers are also listed as optional: `anthropic-version`, which is a string, and `anthropic-beta`, which is an array. The reference curl example still sends both, as `anthropic-version: 2026-10-21` and `anthropic-beta: managed-agents-2026-04-01`.